Anthropic's synthesize-research skill, part of the product-management plugin, scores opportunities on a simple matrix with four dimensions. Impact is calculated as (Users affected) x (Frequency) x (Severity) = impact score. Evidence strength is the level of confidence in the finding. Strategic alignment asks whether the opportunity aligns with company strategy and product vision. Feasibility asks whether the team can realistically address it, taking in technical feasibility, resource availability and time to impact.